An analyst's profile of an acquisitive conglomerate runs to two and a half pages, and he has to decide what goes.

S&P Global's tear-sheet skill (GitHub repository anthropics/financial-services) sets two pages as the maximum for its Investment Banking / M&A tear sheet, which must not spill to a third. Overflow is cut in a fixed order, each cut completed before the next:

1. Omit Ownership Snapshot entirely.
2. Cut Comparable Sector Transactions, the precedent deals, and keep the company's own M&A.
3. Compress Business Relationships to the top 3 competitors plus the top 2 each of suppliers, partners and customers, with descriptors reduced to parenthetical only.
4. Merge Net Debt/EBITDA from the Capital Structure sub-table into the Financial Summary as a single row.
5. Reduce Trading Comps, the peer comparison table, to 3 peers.